Keep, fix or revert: those are the three outcomes available for any change made while moving a multi-agent system toward one agent loop with Anthropic's single-agent-loop-kit. The choice is written down with the name of whoever made it and when it was made. A final entry then states what was left open after the decision. These two items close every change block in the Changes section of the kit's `skill/templates/PLAN.md` template.